**Some of my matter files have almost nothing in them yet. Will the outside counsel email be padded with made-up questions to look thorough?**

It shouldn't be. The `/oc-status` skill in Anthropic's litigation-legal plugin (claude-for-legal repository) draws on each matter's `matter.md` file for context such as current posture and open questions, and it tells Claude not to generate content it doesn't have. In the skill's words, it "doesn't invent specific questions from nothing." When `matter.md` is thin, the drafted email to outside counsel comes out short and asks broad status questions instead of detailed ones.